Settings that exist today may differ later, and so may the way the feature behaves: an organization that limits Claude access to chosen IP ranges should plan for both, because the feature is a beta. Its use falls under whatever agreement the organization has with Anthropic, with the Commercial Terms of Service and the Service Specific Terms as examples of such an agreement. The feature these conditions apply to is IP allowlisting.